Anthropic's classification recipe (https://platform.claude.com/cookbook/capabilities-classification-guide) details how to retrieve examples for a Claude classifier with a vector database and similarity search. The method searches a dataset of examples and returns the most relevant ones for a given query. It has been shown to improve performance from 71 percent accuracy to 93 percent accuracy, and it suits ticket routing where requests are highly variable.